**Checking my memory: for an outcome on an Anthropic deployment, the agent gets three rounds of evaluation and revision by default, and it can't go above 20?**

That is right. The Anthropic Terraform provider's `anthropic_beta_deployment` data source exposes the value as `initial_events.user_define_outcome.max_iterations`, a read-only number. It counts the eval→revision cycles that run before giving up. The default is 3 and the maximum is 20. The attribute sits in `user_define_outcome`, one of the three attributes of the `initial_events` list of events sent to each session immediately after creation, next to `description` (what the agent should produce) and `rubric` (how to grade the outcome).